Building and maintaining a runner image, updating the runners that pick up sessions and, in on-demand mode only, running the orchestrator that starts and stops them are among the duties that come with running Claude Code on an organization's own infrastructure. Anthropic suggests assigning setup and ongoing operation to a platform, developer experience or developer productivity team when an organization adopts Claude Code self-hosted environments.